**Troubleshooting: workflow run status looks wrong in Claude Managed Agents**

These entries cover Claude Managed Agents (beta) sessions whose agent uses dynamic workflows.

**The run was created but isn't shown as running.** A delay is normal. `workflow_run.status_running` is sent at the run's start, and that may be a while later than `workflow_run.created`. You might also see `workflow_run.status_idle` before any running event if the run begins idle.

**After an interrupt, my status label is stale.** Status events are not guaranteed around interrupts. A run that pauses after an interrupt might not emit `workflow_run.status_idle`, and one that resumes after an interrupt might not emit `workflow_run.status_running`. Sending `user.interrupt` stops the agent but ends no workflow run.

**The run went idle and later ran again.** `workflow_run.status_idle` signals a pause, such as one at the session's budget, and not an ending. When the run resumes from a budget pause, a further `workflow_run.status_running` is sent. Only `workflow_run.status_ended` reports the end, and its `result.type` tells you how the run finished.

**The same error was logged twice.** A run that ends in error first gets `workflow_run.error` and then `workflow_run.status_ended`, and the error is the same one. Count it as a single failure.

**My handler crashed on a missing run ID.** The `workflow_run.error` event also reports starts that the server refused. With no run created, `workflow_run_id` is empty: `null` in JSON, Python's `None`, Ruby's `nil`, Java's `Optional.empty()`, or Go's empty string `""`. Read the event's `error` field to see the failure.